**Q: Checking my plan for a shopping widget in an MCP app: adding to the cart goes through `updateModelContext`, and only checkout goes through `sendMessage`. Does that match the mcp-server-dev guidance?**

It does. The widget-templates reference of the `build-mcp-app` skill, in the mcp-server-dev plugin of anthropics/claude-plugins-official, lists this split among carousel patterns that tested well. Silent state, such as cart or selection changes, goes through `updateModelContext`, which informs Claude without spamming the chat. `sendMessage`, which posts a message into the conversation, is reserved for terminal actions, with "checkout" and "done" as the reference's examples.